**A 403 from Google Cloud that a fresh sign-in does not clear**

Priya, a data engineer, reaches Claude through her company's Google Cloud project. She signed in to Google again this morning, yet Claude Code still refuses every request with a message beginning `Google Cloud authentication failed` and ending in `API Error: 403`.

Claude Code shows this message when Google Cloud's Agent Platform returns a 403. Agent Platform uses that status for authorization denials and reports expired credentials with a 401 instead, so a stale sign-in is not the usual explanation. Two causes are typical: the identity Priya authenticates with lacks an IAM (identity and access management) permission, or the model she selected isn't enabled for her project. She should check those two things.

The wording dates from Claude Code v2.1.273. Earlier versions showed a generic `Please run /login` or `Failed to authenticate` message for the same 403.